A Java service for an appliance maker feeds long repair manuals to Claude through a tool. The tool returns its text with `BetaToolResultBlockParam.Content.ofString()`, and the developer sees no place to ask for the manual to be cached for later calls.

The way in is to return blocks. The Claude Java SDK's tool runner, a beta feature that executes tools and returns their output to Claude, does not currently support `cache_control` on the outer `tool_result` block, the wrapper around the tool's output. Prompt caching is configured inside the content.

Two changes are needed in the tool's function. Build the returned `BetaToolResultBlockParam.Content` with `ofBlocks()` in place of `ofString()`. Then, on the `BetaTextBlockParam` builder for the inner text block, call `.cacheControl(BetaCacheControlEphemeral.builder().build())` alongside `.text(...)`.